HIPAA readiness, one of three data handling arrangements Anthropic offers for the Claude API, is the one intended for protected health information (PHI). It works by guarding PHI throughout its lifecycle with encryption, access controls, and audit logging, a broader set of privacy and security safeguards than zero data retention (ZDR) applies. Immediate deletion is not a requirement of HIPAA readiness. An organization that handles PHI uses this arrangement and does not have to obtain ZDR alongside it.